Two arguments change together when a label-only ticket classifier with thinking off moves between Claude models. On Claude Haiku 5.5 the pair is `model="claude-haiku-5-5"` with `thinking={"type": "disabled"}`. The Claude Sonnet 5.5 version, in the Anthropic Python SDK, is shown here. Both models turn thinking off only at `high` effort or lower.

```python
client = anthropic.Anthropic()

prompt = (
    "Classify this support ticket as billing, bug, or feature "
    "request. Reply with the label only: Please add a dark mode."
)

response = client.messages.create(
    model="claude-sonnet-5-5",
    max_tokens=1024,
    thinking={"type": "between_tools"},
    messages=[{"role": "user", "content": prompt}],
)

for block in response.content:
    if block.type == "text":
        print(block.text)
```

The loop prints `block.text` from each text block that `client.messages.create` returns.